Running a Claude Managed Agents session with no spending limit, after it was created with one, is a permanent choice for that session. A removed budget can never be re-added. The raw HTTP request that removes it (beta `managed-agents-2026-04-01`) is `POST https://api.anthropic.com/v1/sessions/$SESSION_ID` with this body:

```json
{ "budget": null }
```

If the session only needs more room and should keep a cap, post a new `budget` with a higher `max_list_cost` to the same endpoint. That value must exceed the list cost already consumed.